# Self-test: four rollback situations with grants enabled

These questions cover self-hosted Claude Managed Agents with workload authorization grants (WAG), a beta feature. A grant is a short-lived JSON Web Token that your server signs for an agent and trades at an authorization server. The `agent_identity.wag` setting configures grants on the server, and a `wag` vault credential points at the protected MCP server.

**1. Your rollback target supports grants, yet it won't start with your current `agent_identity.wag` block. Which setting should you suspect?**

Check `client_id`. Support for grants doesn't imply support for this setting, and a release that lacks `client_id` under `agent_identity.wag` can't start when it's set.

**2. You took the hosts of your `wag` credentials and authorization servers out of the `mcp` lists and `CMA_MCP__ALLOWED_HOSTNAMES`. The server now fails at startup because a different setting lists them. Do you add them back?**

No. Remove the hosts from that other setting as well. If doing so leaves an entry empty, remove the entry too.

**3. The old release's `agent_identity.direct.audiences` holds an authorization server's token endpoint but not its issuer URL. Is that acceptable?**

It isn't. Both values must stay out, for every authorization server. With either one listed, an MCP server could offer an agent token at the authorization server as a grant.

**4. You're moving from a newer release back to an older one and need the complete procedure. Where is it?**

It's in the documentation inside the newer release's archive. The full steps come with the release that you're leaving.